**Proxies or runners first? We have several copies of the self-hosted Agent Proxy and a pool of runners to bring up to a new Claude Code.**

Proxies go first. Update every copy of the self-hosted Agent Proxy, and move on to its runners only after all copies are done.

You update a runner by replacement: swap it for one that has the new Claude Code, then check that the replacement uses the proxy. Plan around active work, because replacing a runner while it's running interrupts its sessions.

One step can come even earlier. If the proxy's secrets file has an `identity:` entry, limit that entry's cloud access before you update any proxy, since a newer proxy can allow cloud calls that the current one refuses.